A developer at a sports analytics firm tries to register the firm's Amazon S3 bucket with Anthropic and is refused. He rechecks the account ID and bucket name, finds no mistake, and wonders what else could be wrong.

The refusal may concern the organization and not the request's fields. He is creating an External Storage (Anthropic's record of a bucket) through the Admin API for customer-owned storage, part of the Enterprise Frontier Safeguards beta, and the response distinguishes two cases.

An `error.details.error_code` of `organization_not_eligible` means that customer-owned storage isn't available to his organization. The other case is missing approval: the organization is able to make these requests, but Anthropic hasn't approved its use of customer-owned storage. That response directs him to contact the firm's Anthropic account team.